Keeping an Instagram Reel understandable when the sound is muted, or when the screen is small, is the goal of one skill in the Claude marketplace plugin Instagram Reels Skills - Automations.app. To that end, the skill checks the Reel's captions and overlays, its narration and sound mix, and its rights. This review skill goes by the identifier reels-accessible-audio-text.